**Q: Does our egress allowlist sandbox Claude Code in the terminal too? Every entry in ours is an object.**

Not with that list. Where Claude Code in the terminal follows your Enterprise Admin Console settings, it doesn't get the object entries of `allowedEgressHosts`, the egress allowlist for Claude Desktop on third-party (3P). Objects are entries such as `{ "host": "$packageManagers", "surfaces": ["claude", "code"] }`, which Claude Desktop 20.3155.0 or later supports.

If every entry is an object, the list doesn't turn on the sandbox in the terminal, and shell commands there can reach every host. To limit those commands, list hosts by name as plain strings:

```json
["docs.example.com", "*.example.corp"]
```